**Our audit tool on Windows never sees `cat` or `grep` start, even though Claude Code clearly ran them. Is something broken?**

Probably not. On Windows, Claude Code can run some read-only Bash commands inside its own process, without starting the programs that the command names. A command such as `cat notes.txt | grep TODO` is one example, so a tool that watches for those programs may have nothing to record. If your security or audit tools need these commands to run in Git Bash, set the environment variable `CLAUDE_CODE_DISABLE_IN_PROCESS_SHELL_READS` to `1`.